**Admin removal through the Admin API: two caveats**

Admin removal through the Admin API is possible in a Claude Console organization, subject to two caveats. First, the request has to carry the right credential. Second, a few organizations get a 400 error back whichever credential they send. Check that each removal request succeeds, because a failed one leaves the admin's access in place. Claude Enterprise organizations are a separate case: the API can't remove their admins.